**Confirming which authorization server answered an MCP client**

After a user logs in through the browser, a Model Context Protocol (MCP) client receives a redirect carrying an authorization code along with `iss`, which identifies the issuer. Having noted the issuer earlier in the flow, the client checks `iss` first and only afterwards sends the code to get a token for the HTTP-based MCP server. The standard MCP authorization draws on for identifying the issuer this way is RFC 9207, Authorization Server Issuer Identification.